**Why `localhost:8080` reaches the proxy from cloudflared**

In the Docker Compose stack for Claude Platform's MCP tunnels (research preview), cloudflared forwards requests to `http://localhost:8080`, even though the proxy listening on that port is a separate container. The address works because the two containers share one network namespace, the proxy's. One line in the `cloudflared` service definition sets this up, in both the programmatic-access and manual compose files, and that line is the `network_mode` setting:

```yaml
# Share the proxy's netns so localhost:8080 reaches it.
network_mode: "service:mcp-proxy"
```